Seeing every intermediate message of a tool-using conversation with Claude means looping over the tool runner, a beta feature of the Claude API SDKs that executes requested tools on the application's behalf. The loop continues until Claude returns a message without a tool use or a configured iteration limit is reached, and a `break` statement can end it sooner. Each language keeps its native idiom. PHP code writes `foreach ($runner as $message)`, Java code holding a `BetaToolRunner` writes `for (BetaMessage message : runner)`, and Ruby code passes a block: `runner.each_message do |message| ... end`.